The value `07c030f6-5743-41b7-ba00-0a6e85f37c17` is the app ID in the admin consent URL below, except in FedRAMP and GovCloud deployments, whose Anthropic representative supplies another ID.

```text
https://login.microsoftonline.com/YOUR_TENANT_ID/adminconsent?client_id=07c030f6-5743-41b7-ba00-0a6e85f37c17
```

A tenant administrator fills in the Directory (tenant) ID shown under **Entra admin center → Overview**, opens the link once for the whole organization, and accepts, which also approves the listed write permissions tenant-wide. The result is a service principal in the tenant, with no secret changing hands. The ID belongs to Anthropic's multi-tenant connector app, which Claude Desktop on 3P uses for its remote Microsoft 365 connector.